# How to find Confluence content and convert its body format

These steps follow the Confluence Cloud API reference in the confluence plugin of Anthropic's claude-tag-plugins repository. All three calls use the v1 API under `/rest/api/`.

1. **Fetch the body.** Call `GET /rest/api/content/search`, which covers pages, blog posts, attachments and comments. The `cql` parameter, a query in Confluence Query Language, is required; `cqlcontext`, `expand`, `cursor` and `limit` are also accepted. Put `body.storage` in `expand` to get the storage-format body. Other useful values are `body.view`, `space`, `version`, `history`, `metadata.labels`, `ancestors` and `children.page`. Follow `_links.next` to paginate.

2. **Check that the conversion is supported.** From `storage`, the targets are `atlas_doc_format`, `editor`, `export_view`, `styled_view` and `view`. From `atlas_doc_format`, they are `editor`, `export_view`, `storage`, `styled_view` and `view`. From `editor`, the one listed target is `storage`.

3. **Submit the job.** The target format goes in the path, and the body names the current format:

```
POST /rest/api/contentbody/convert/async/view
{"representation":"storage","value":"..."}
```

The response is `{"asyncId":"..."}`. Only this async form remains, since the synchronous `/contentbody/convert/{to}` endpoint was removed in April 2025.

4. **Poll for the result.** Call `GET /rest/api/contentbody/convert/async/{id}` and read `status`, which is `WORKING`, `QUEUED`, `RERUNNING`, `COMPLETED` or `FAILED`. At `COMPLETED`, the converted body is in `value`. The reference says to bound the poll loop and to stop on `FAILED`, where the `error` field gives the reason. Results are cached for about 5 minutes.